**Running many agent sessions on your own cluster, each kept apart**

Priya runs the platform team at a logistics company. Dozens of Claude Managed Agents (CMA) sessions need to run at once on her Kubernetes cluster, and she was about to script a pod launcher by hand so that sessions would not share an environment.

The `sandboxes/` directory of the anthropics/anthropic-cli repository already covers this. It holds the pieces for self-hosted CMA sandboxes, with one isolated sandbox per session:

- `dispatcher/`: the Go dispatcher binary.
- `image/`: the image that each sandbox runs.
- `kubernetes/`: the Helm chart that deploys both, with its install guide.

On the cluster, every session becomes one gVisor pod, managed by the kubernetes-sigs Agent Sandbox controller. Priya follows the install guide, deploys the chart and drops her launcher script.